**Q: One of my subagents scored worse after I folded it into the main agent using Anthropic's single-agent-loop-kit. Is going back to the router handoff my only option?**

No. Step 4 of the skill in Anthropic's single-agent-loop-kit GitHub repository, "Keep a subagent, called as a tool", covers this case. It applies to any subagent that lost its fold comparison (folding means turning a subagent into a skill and tools inside the main agent) and to any subagent whose verdict is `as-tool`. The subagent keeps its own context. Only the way it is reached changes: the main agent calls it like any other tool, receives a structured result and stays in charge of the conversation. The kit describes this as a safe early step because the subagent needs no rewrite.